**Q: Why must an NCR from Claude for Manufacturing explain its suspect quantity? Isn't the number enough?**

The number alone does not say what was assumed. In the `ncr-writeup` skill of Anthropic's Claude for Manufacturing plugin, which writes nonconformance reports (NCRs), `scope_reasoning` is a required field explaining how the suspect quantity was reached. It is required because a run-wide cause and a single-part cause point at completely different root causes. The skill's reference gives this example:

> "All 480 parts on WO-88201 were machined from LOT-77219 on one setup with no intervening tool change, so the whole lot is suspect until sampled. The 3 found were a first-article recheck, not a full inspection."